**Entering a gateway URL in the Office add-in**

Only the base address of the LLM gateway, such as `https://litellm.example.com:4000`, belongs in the URL field of the Claude for M365 add-ins. Adding `/v1/messages` to the end is the mistake to look for and remove. This check applies when Claude for Excel, PowerPoint, Word, or Outlook fails to reach the API path it expects, a condition that the add-in reports as 404 Not found.